**Q: Our company already has a commitment with Anthropic. I assume it can't go toward a third-party product like Datadog Agent Observability?**

It can. Datadog Agent Observability is available to buy through the Claude Marketplace, and its listing says, "If you have an existing Anthropic commitment, you can apply it here." The condition is that the organization already has such a commitment with Anthropic. For working out how to purchase, the listing invites buyers to contact the team to find the right path for their organization.